**CA's done (`data/ca.crt`, `data/ca.key`). What are the commands to issue `tls.crt` for the MCP tunnel proxy?**

For the manual Docker Compose install of MCP tunnels on Claude Platform (research preview), write an extension file, create an RSA 2048 key with a certificate signing request (CSR) whose CN is your tunnel domain, and sign it for 90 days:

```bash
cat > data/tls.ext <<EOF
subjectAltName = DNS:${TUNNEL_DOMAIN},DNS:*.${TUNNEL_DOMAIN}
authorityKeyIdentifier = keyid,issuer
extendedKeyUsage = serverAuth
EOF

openssl req -newkey rsa:2048 -nodes \
  -keyout data/tls.key -out /tmp/server.csr \
  -subj "/CN=${TUNNEL_DOMAIN}"
openssl x509 -req -in /tmp/server.csr \
  -CA data/ca.crt -CAkey data/ca.key -CAcreateserial \
  -out data/tls.crt -days 90 \
  -extfile data/tls.ext
```

The extensions come from `-extfile` on purpose. The alternative, `-copy_extensions`, exists only in OpenSSL 3.0 and later, whereas `-extfile` keeps the command working on OpenSSL 1.1.x.